**A monthly allowance for API calls bundled with a plan**

Developers looking for credits to put toward API usage should check which Claude plan they hold. On October 7, 2026, Anthropic announced that certain plans came with API credits each month, along with a guide on how to claim them. The announcement listed three qualifying plans by name: Claude Max, Claude Ultra and Claude Team.